**Finding the Claude IDs you can call from an AWS region**

In most AWS regions, Amazon Bedrock answers a request that carries a bare Claude base model ID with an HTTP 400 error and asks for an inference profile instead. An inference profile ID adds a routing prefix such as `global` or `us` in front of the base ID. To see which of these prefixed IDs are callable from the region where you work, ask the AWS CLI for the list with `list-inference-profiles`, and put your region where the example has `us-west-2`:

```bash
aws bedrock list-inference-profiles --region us-west-2
```